Samir is adding a cloud service to his Claude Code plugin. Users log in to that service through a browser page, and he assumes he must write code to open the login, save credentials and renew them.

He doesn't. For an SSE (Server-Sent Events) Model Context Protocol (MCP) server that uses OAuth, the plugin-dev mcp-integration reference shows a configuration holding only `type` and `url`:

```json
{
  "hosted-service": {
    "type": "sse",
    "url": "https://mcp.example.com/sse"
  }
}
```

That is enough because Claude Code handles the OAuth flow itself. It prompts the user to authenticate on first use and opens the browser for the flow. Tokens are then stored securely and refreshed automatically. Samir adds no authorization header for this case.